Six output choices are available when getting a doc out of Claude Docs: Google Docs, plain text, HTML, Markdown, PDF, and Word. A user who wants, for example, a PDF or a Markdown file selects that option after clicking the Export control. Anthropic gave these instructions in the December 2, 2026 announcement about exporting shared Claude Docs.